**`validate_document` (Claude Cookbook content moderation guide)**

`validate_document` is a static checker in the Claude Cookbook guide "Content policy enforcement with Claude". It lives in `engine.py`, the Python file that also holds the model-free rule engine. The policy compiler, the stage in which Claude turns written policy clauses into JSON rules, uses it in its repair loop. The notebook imports it next to `evaluate`:

```python
from engine import evaluate, validate_document
```